**Differing time units between a routing and its actuals**

The data-consolidate skill in Claude for Manufacturing has a rule for cases where a routing and the operation actuals for the same part and operation carry different time units. Both rows are flagged, with both units named, and the dataset keeps each value exactly as its source system wrote it. Minutes to hours is an exact conversion factor, yet it is not applied to the dataset, because a silently harmonized column would hide that the two inputs disagreed.